`SESSION_SECRET` is an environment variable used for session signing and encryption in a Zoom App. The Zoom Apps SDK environment variables reference in the partner-built Zoom plugin, part of Anthropic's knowledge-work-plugins GitHub repository, lists it among the standard `.env` keys with the status "Recommended". Unlike the client ID and client secret, which are looked up in Zoom Marketplace, this value is one that developers generate and manage in their own secret manager.